Claude Fable 5.2, measured before its release, was compared with Claude Fable 5.1 at matching effort levels on Anthropic's internal defect-search benchmark on Claude Managed Agents, each model working without subagents. At `low`, Claude Fable 5.2 gained 3.6 points of mean F1 and cost 32% less per run. At `medium`, the gain was 3.8 points and the saving 37%. At `high`, the lead widened to 6.1 points while the saving narrowed to 21%. All three 95% intervals for the score differences sat above zero.